**Making `anthropic` treat declined requests as other providers do**

On `bedrock`, `vertex`, `foundry`, and `gateway`, a self-hosted Claude Managed Agents turn ends with a refusal when a safety classifier declines the request. With `anthropic`, another Claude model can answer instead, and the server requests that by default for agents without a pinned region. To get the refusal behavior there too, so that no model outside your agents' choices replies, set `inference.model_fallback` to `false` and apply the change. Delete that setting ahead of any provider switch, since the other providers don't accept it.